**I want my pager alert to auto-resolve when the Inference hooks breaker heals itself. Which Activity Feed event marks that?**

None does. The circuit breaker in Claude Enterprise Inference hooks, which stops checks after sustained failures of your AI security server, can reset by itself, but that automatic recovery isn't recorded in the Activity Feed in any mode. Your alert can open on `inference_hooks_circuit_breaker_tripped` (recorded when the Compliance API is enabled), yet the feed offers nothing to close it with.

There is a second gap to plan for. While the breaker is tripped, no per-request Inference hooks activities are written, so the trip activity alone stands for that window. The endpoint health area of the Inference hooks settings page shows the **Endpoint status**, such as Healthy or Tripped.